A high school teacher preparing a lesson on AI wants to explain to students why a model might decline to answer when the answer appears in the text it was given.

Anthropic offered an explanation for Claude 2.1 in its December 6, 2023 article "Long context prompting for Claude 2.1." The model was trained on a mix of data aimed at reducing inaccuracies. Part of that was learning not to answer a question based on a document if the document doesn't contain enough information to justify the answer. Anthropic believed that this data, whether general or task-specific, made Claude 2.1 less likely to answer questions based on an out-of-place sentence embedded in a broader context. The teacher should present this as Anthropic's belief about the cause, which is how the company framed it.